# Worked Example: One Expense Through the Payhawk Plugin for Claude

This illustration follows a single travel expense through the Payhawk plugin for Claude, from an employee's submission to a manager's decision.

**Step 1: Connect.** The employee needs an active Payhawk account. She signs in with her Payhawk login through OAuth, an authorization method, and has no API keys to manage.

**Step 2: Submit.** Back from a trip, she tells Claude she wants to submit an expense and snaps in the receipt, which auto-matches. In the same conversation she can log mileage, submit a reimbursement, check her card's balance and limits, or request a new card.

**Step 3: Track.** Later she asks where the approval stands.

**Step 4: Decide.** Her manager asks Claude what is waiting on him. He reviews the expense with its documents and policy context, then either approves it or returns it, staying in Claude throughout.

Several of the plugin's listed tool names echo these steps: `create_expense`, `get_expense`, `get_expense_approval_status` and `approve_or_return`. Its other expense and approval tools include `get_expense_report`, `get_expense_category`, `complete_expense_review`, `confirm_expense_subscription` and `add_comment`. For cards it lists `create_card_request`, `get_card_request` and `get_card`.

**Limits on each step.** Payhawk's marketplace listing says that every action respects the organization's approval workflows, spend policies and roles. A write, meaning an action that changes data, is limited to what that person could already do in the Payhawk app. The employee and the manager therefore each keep the permissions they have there. Sensitive actions ask for confirmation before they run.